**File types outside the `sensitivityLabels` list**

The `sensitivityLabels` list, which names the Microsoft Purview labels that Claude Desktop's local Microsoft 365 connector blocks, checks Word, Excel, PowerPoint, PDF, and MP4 files in SharePoint and OneDrive. It doesn't block other file types, such as text files, images, and archives. The gap applies to such files stored in SharePoint or OneDrive, and also to those attached to an email that isn't itself blocked.